`MessageStream.fromReadableStream(res.body!)` runs in the browser and reads a Claude message stream relayed by a server, offering `.on("text")` and `finalMessage()` with no API key. It is imported from `@anthropic-ai/sdk/lib/MessageStream` in the TypeScript SDK and pairs with a server route that returns `new Response(stream.toReadableStream())`, so no custom wire format is needed. Every event crosses the relay, thinking and tool calls included; send just the text if users shouldn't see those.

```typescript
// Browser; res is the response from the server route
import { MessageStream } from "@anthropic-ai/sdk/lib/MessageStream";

const stream = MessageStream.fromReadableStream(res.body!);
stream.on("text", (text) => console.log(text));
const message = await stream.finalMessage();
```